When the same URL is configured twice, once as an MCP (Model Context Protocol) server inside Claude Code and once as a connector on your claude.ai account, Claude Code uses the entry you added in Claude Code. Switching to the claude.ai version means removing the duplicate. Instructions for doing that, along with the connector itself marked as hidden, appear when you run the `/mcp` command.